Claude Code v2.1.234 changed how `/tui`, the renderer-switching command, treats restricted sessions. Before that version, running it in a session with restrictions that a restart can't carry over restarted Claude Code anyway, and the relaunched session ran without those restrictions. From v2.1.234 on, Claude Code refuses the switch, changes nothing, and shows `Cannot switch renderers in this session` with the restrictions named in parentheses.